# Case study: a nightly research agent meets self-hosted Claude Managed Agents 0.20.0

A team runs an unattended agent each night. Its system prompt lists two URLs, it has every tool from three MCP (Model Context Protocol) servers enabled, and its sandbox scripts download data through the egress gateway. Here is what the upgrade from 0.18.0 touches.

**The URLs.** Release 0.20.0 restricted the `web_fetch` tool to URLs from certain sources. A system prompt isn't among them, so the team has its scheduler send both links in a user message. It also revises its forecast: every fetch makes an extra model request that the inference provider bills, so 40 fetches add 40 requests.

**The scripts.** One script addresses `Data.Example.org`. The gateway can refuse requests whose hostnames aren't lowercase, so the line becomes `data.example.org`.

**The MCP tools.** Each model request became able to carry up to 256 KiB more of these tools' input schemas. That can raise cost, and it carries a harder risk: a request that overflows the context window ends the session. The team enables only the handful of tools this agent needs.

**The stopping point.** The team had counted on turns ending at 500 model replies. A turn that calls sandbox or custom tools no longer stops there, and this agent uses its sandbox constantly. Nobody watches the session overnight, so it gets a session budget. The amount is in cents, and the team enters "500" for $5.